# Decision guide: judging and fixing a veloVI result

RNA velocity uses the ratio of unspliced to spliced RNA to tell whether genes are being upregulated or downregulated. This guide applies the criteria in the veloVI reference of the scvi-tools skill, part of Anthropic's bio-research plugin, to a finished veloVI run.

**Do the plots agree with what is known about the cells?** By the reference's criteria, the signal is good when the streamlines trace the differentiation you expect, when latent time (pseudotime from velocity) correlates with known biology, and when the phase portraits show clear dynamics.

**Do the streamlines look random or chaotic, with no correlation to known markers?** That is a poor signal. It may point to insufficient unspliced reads, to cells that are at steady state, or to technical issues.

**Which specific symptom do you see?**

- *There is no velocity signal.* The listed cause is low unspliced counts. Check the sequencing depth and use kb-python, the kallisto|bustools route for generating spliced and unspliced counts.
- *The direction is reversed.* The root was assigned wrongly, so set the root cells manually.
- *The streamlines are noisy.* Too many genes are included, so reduce `n_top_genes`.
- *A memory error appears.* The dataset is large, so reduce `batch_size`.

The last two settings sit in the preprocessing call and the training call, shown here with the values that the reference starts from (`scv` is scVelo and `vae` is the veloVI model):

```python
scv.pp.filter_and_normalize(
    adata,
    min_shared_counts=20,
    n_top_genes=2000
)

vae.train(
    max_epochs=500,
    early_stopping=True,
    batch_size=256
)
```